A genealogy app lets Claude search scanned census transcripts with shell commands. A search for a common surname prints an enormous number of lines, the app forwards all of them, and the request is rejected.

With the Claude API's bash tool (`bash_20250124`), the application returns command output in a `tool_result` block. The API doesn't truncate tool results, and it rejects an oversized request. To prevent token limit issues, the application shortens large output before returning it to Claude. This Python helper keeps the first 100 lines by default and appends a note with the total line count:

```python
def truncate_output(output, max_lines=100):
    lines = output.split("\n")
    if len(lines) > max_lines:
        truncated = "\n".join(lines[:max_lines])
        return f"{truncated}\n\n... Output truncated ({len(lines)} total lines) ..."
    return output
```

Output with no more than `max_lines` lines passes through unchanged.